Listing further speed options is premature if streaming or prompt caching in a Claude API application is configured but not actually working. Evidence from code or logs comes first, and nonzero cache reads are one example of it. After that, the other suitable changes are set out a line apiece, ending with whichever paid options fit, each flagged as more expensive. That ordering is what `/claude-api latency-optimize` gives a team asking what remains after streaming and caching.